# Checklist: downloading your work from the standalone Claude Science app

Moving work to Claude doesn't require a download. Use this checklist only if you can't add your work at claude.ai/move-claude-science or you want your own copies, such as older file versions. If your organization has HIPAA compliance enabled, save your skills and Specialists, because they don't come over. Every step needs access to the standalone app, which stops after December 16, 2026 (January 8, 2027 for Enterprise).

1. **Files Claude created, once per project.** Open the project, select its name, then **Download artifacts…**. Check the files you want, noting that hidden files start unchecked, and select **Download**. The zip file holds the newest version of each file, without comments.
2. **Files you uploaded.** Open **Files** and choose **Download** from the file's menu.
3. **Older versions, once per version.** Open the file, use the arrows beside the version number (such as v3) to reach the version you want, and select the **Download** icon. Older versions are marked "(old)."
4. **Chats, once per chat.** From the chat's menu, choose **Export session**, then **Download**. The result is a JSON file of that chat. Files aren't in it, so download those as well.
5. **Custom skills, once per skill.** Open **Settings > Skills**, select the skill, and choose **Download skill** from its menu. A skill marked **Draft** can't be downloaded. Copy its folder from the **skills** folder inside your **orgs** folder instead.
6. **Specialists, once per Specialist.** Open **Settings > Specialists**, select one, and copy its **Instructions**. Also write down its description, skills, and connectors.